**Finding plugins without a finished scan**

A reviewer may want to see not only plugins with a worrying verdict but also those with no verdict reported. In a Claude Enterprise security inventory built on the Plugins API, that is a stricter, optional check. Consider first whether content scanning is on, because where it is off the check can put the entire plugin list in the review queue. The condition itself is short: flag the plugin when `content_scan` is `null` or when `content_scan.assessment` is `null`.